**`served_version_pinned`, `content_scan` and `updated_at` across SDKs**

These three Claude Enterprise Plugins API fields are spelled differently in four SDK languages. They report whether a plugin is pinned to a version, the state of a content scan, and the plugin's update timestamp.

| API field | Java, PHP | C#, Go |
| --- | --- | --- |
| `served_version_pinned` | `servedVersionPinned` | `ServedVersionPinned` |
| `content_scan` | `contentScan` | `ContentScan` |
| `updated_at` | `updatedAt` | `UpdatedAt` |

Java and PHP begin each name with a lowercase letter, while C# and Go begin it with a capital.